A rapid-fire pub-quiz bot on Claude Sonnet 5.5 never sits idle. Its developer tests a build with background refresh pings against a build without them, sees a 4% gap, and prepares to ship the cheaper one.

With no pauses, the two builds are the same thing. A keep-alive strategy sends small extra requests to refresh the Claude API's 5-minute prompt cache only during waits; without waits it sends none and matches the plain 5-minute setting. Anthropic's no-pause triage sessions on Claude Sonnet 5.5 show how much noise remains: those two equivalent setups differed by as much as 23% within a single run. A difference of a few percent in Anthropic's three-run averages is therefore not a clear effect, and the quiz bot's 4% proves little. Re-billing one session's recorded tokens at another setting's prices, as Anthropic did, removes between-session noise.